When your code runs a tool call with whatever arguments Claude supplied, you may want those arguments held to the tool's declared schema. The Claude API does this through strict tool use, switched on per tool with `strict: true`:

```json
{
  "name": "search_database",
  "description": "Call this when the user asks about stored orders",
  "strict": true,
  "input_schema": {
    "type": "object",
    "properties": {"query": {"type": "string"}},
    "required": ["query"],
    "additionalProperties": false
  }
}
```

Count how many tools carry the flag: the limit is 256 per request on Claude Sonnet 5.6 and Claude Opus 5.6. CMEK organizations cannot use the setting with Claude Mythos or Claude Fable models.